**Decision guide: how readily should a Claude agent act?**

Claude's latest models, the generation that includes Claude 4.6 and later models, are trained to follow instructions precisely, so wording affects whether they use a tool. "Can you suggest some changes to improve this function?" can produce only suggestions. "Change this function to improve its performance." leads to actual changes. When you cannot control how users phrase requests, set a default in your prompt.

**Choose a proactive default** when users usually want the work done. Add a system prompt block such as `<default_to_action>`. It tells Claude to implement changes instead of only proposing them, and to infer the most useful likely action when intent is unclear. It also asks Claude to look up missing details with tools instead of guessing, and to judge whether a tool call such as a file edit or read is intended.

**Choose a conservative default** when Claude should act only on request. A block such as `<do_not_act_before_instructions>` tells it to leave implementation and files alone unless clearly instructed. Ambiguous requests get information, research and recommendations, and edits wait for an explicit request.

**Change the tone instead** when tools fire too often on Claude Opus 4.5 or Claude Opus 4.6. These two models respond more strongly to the system prompt than their predecessors, so text written to cure undertriggering on tools or skills might now cause overtriggering. Replace "CRITICAL: You MUST use this tool when..." with "Use this tool when...".